The managing partner of an advisory practice is deciding whether staff may use a new review tool, and her first question is whether it could send a trade to market on a client's behalf. For the portfolio-rebalance-review skill in Claude for Financial Advisors, the answer is stated in its execution note. The skill drafts a rebalance plan, a table of proposed buys and sells that would bring a household back toward target, and it never stages, places or executes an order. The plan is a draft for the advisor to weigh. If the advisor decides to act on any of it, the orders go through the advisor's own custodian workflow. Staging is ruled out along with placing and executing, so the skill does not prepare an order for later release either.